Which categories of legal intake can be templated, which need a human from the start, and where and why the queue was backing up: these questions were covered by Claude's analysis of 742 Jira tickets. Those tickets were the entire intake backlog of Anthropic's legal team. According to Anthropic's guide "How teams at Anthropic use Claude Cowork," the findings changed the way that team structures its intake.